Seeing which commands and servers a plugin's or marketplace's own files name is the job of the `Runs` list, which Claude Code 2.1.333 added to `claude plugin validate`. For the names registered by a mod, meaning a plugin's code that extends Claude Code, the same version extended the JSON form of the command. Calls that may register further names carry a mark there.

```
claude plugin validate --json
```